Drivers using a car-maintenance helper mention road trips, playlists and parking complaints while asking about oil changes. The developer wants the saved notes limited to service history and has started writing a keyword filter to discard the rest.

A prompt instruction addresses this more directly. The helper uses the Claude API memory tool with `claude-opus-5-6`: Claude decides what to record in files under `/memories`, and the app's handler stores it. Developers can guide what gets written through their prompt, following the pattern "Only write down information relevant to \<topic> in your memory system." For this product the topic is filled in as follows:

```text
Only write down information relevant to vehicle maintenance in your memory system.
```

The tool entry stays `{"type": "memory_20250818", "name": "memory"}`, which is its entire configuration.